**When a Claude Code skill activates on the wrong requests**

A skill that fires on requests it wasn't meant for may need a better description, and Claude Code has a plugin that can suggest one. It builds one set of prompts that should trigger the skill and another set that should not, then measures the hit rate. Where activation goes wrong, you receive proposed description edits. This capability of the skill-creator plugin is called description tuning.